**Q: The Python examples for Claude that I keep seeing create the client with empty parentheses. Where does my key go? I assumed I had to paste it into the script.**

You don't need the key in your code. In the Anthropic Python SDK, a client constructed with no arguments picks up the API key from the `ANTHROPIC_API_KEY` environment variable:

```python
import anthropic

client = anthropic.Anthropic()
```

Set `ANTHROPIC_API_KEY` in the environment where the script will run, spelled exactly that way, and then start the program. The resulting `client` object is what you use to send requests to the Claude API, for example through `client.messages.create`, including requests that offer tools to Claude.